**Claude Science background work in the Compliance API**

Claude Science, the desktop app, does background work of its own, such as naming the conversation. In the Compliance API's local session list (Claude Enterprise sessions on users' machines), that work can be listed as separate sessions. App version changes the picture: on newer versions the background work includes the reviewer and delegation tracks, while on older versions some of it appears as extra messages inside the conversation's own transcript. Both outcomes are expected.